A founder with three teammates in a small logistics company has an agent running. Her colleagues don't live in the terminal, and they want to see what the agent is and look through what it produces.

Anthropic's launch-your-agent skill for Claude Code calls this an internal surface. Part of it already exists: the agent-overview page that the skill generates, `agent-overview.html`, doubles as a minimal spec and status view of the Claude Managed Agents setup.

For more than that, the skill offers a generated interface as a tailored extension, but only when it suits the need. It can be graphical output, a results viewer over the Files/Sessions API, or a way to interact with the agent. Claude Code builds it in a follow-up session, as v1 work and not part of v0. Her teammates' wish to browse outputs points to the results viewer.